Claude chooses the wrong tool. The backend refuses a call. A spinner freezes. Input tokens climb each time a tool result comes back. These are typical troubles for an application built on the Messages API once its basic tool use, in which Claude calls a tool and the developer's code returns a result, is up and running. Matching each trouble to the right fix is what Claude Academy teaches in "Tool use with the Messages API".